The quiz generator for a pub-trivia league has one hand-written function for calling the Claude API. Sometimes it receives a Developer API key and sometimes an access token, and the developer wants a single line of header code that suits both instead of an if-statement.

`Authorization` is the header for that, since its bearer value accepts either kind of credential:

```http
Authorization: Bearer <token>
```

Here `<token>` may be an access token or a Developer API key.

The alternative header, `x-api-key`, cannot do the same job. It is a legacy fallback for `Authorization`, it is not required, and it holds only a Developer API key. Access tokens don't go in it. A request that sets `x-api-key` with a Developer API key may omit `Authorization`, but standardizing on the bearer form lets the trivia function treat both credentials alike.